The MCP connection checklist in Anthropic's "The Complete Guide to Building Skills for Claude" applies when a skill loads but its calls to an MCP server fail. Its first step is to verify that the server is connected: in Claude.ai, Settings > Extensions > [Your Service] should show "Connected" status. Its second step is to check authentication, confirming that API keys are valid and not expired, that proper permissions/scopes are granted, and that OAuth tokens are refreshed.